The lifecycle sweep in Anthropic's oncall-kit is a scheduled routine that periodically checks each open incident for signs that it has been abandoned. If a channel runs it, incidents carry one of four states. Two are open: `active` and `stale`. Two are closed: `mitigated`, meaning the fix is in and the incident is still being watched, and `resolved`, meaning done. Only humans close incidents or reopen them.